**Besides rewriting the prompt, what else can I change to get better Claude summaries, especially of long documents?**

Two of the iterative improvement steps in the Claude Cookbook guide "Summarization with Claude" (August 7, 2024) sit outside the prompt wording. The first applies to long documents: experiment with different chunking strategies, that is, different ways of splitting the text into pieces for summarization. The second comes after Claude responds: implement post-processing steps that enhance the quality of the summary.

One works on how the input is divided, and the other works on the output. The guide lists both among the steps for improving the results of its Promptfoo evaluation, alongside refining prompts and tuning `max_tokens`.